**Adding content filtering to Claude Code on Amazon Bedrock**

Content filtering for a Claude Code deployment on Amazon Bedrock starts in the Amazon Bedrock console, where the filter is created and a version is published. One condition depends on routing. On the Invoke API, Claude Code resolves its built-in default models to cross-region inference profile IDs with prefixes such as `us.` or `eu.`, and a deployment using such profiles should have Cross-Region inference enabled on the filter. The AWS feature that does this filtering is Amazon Bedrock Guardrails.